The malware-analysis team at a software company has passed one of Anthropic's verification programs, which Claude Mythos 5.2 requires. Its pipeline currently calls Claude Fable 5.2 through Claude Platform on AWS, and an engineer plans simply to swap the model name.

He should check the platform first. Verified organizations can reach Claude Mythos 5.2 as `claude-mythos-5-2` on the Claude API, on Claude Models on Google Cloud (Anthropic managed or Google managed), and on Claude in Microsoft Foundry, where it runs on Anthropic infrastructure. It is also on Amazon Bedrock, on the `bedrock-runtime` endpoint only, through an inference profile ID such as `global.anthropic.claude-mythos-5-2`. Claude Platform on AWS offers Claude Fable 5.2 but isn't among the platforms for Claude Mythos 5.2, so the engineer needs to pick one of those that are.